A demand-letter slug in the litigation-legal plugin of Anthropic's claude-for-legal repository is the name of the folder that holds one letter's files under `demand-letters/`. It follows the pattern `[type]-[counterparty]-[yyyy-mm]`. The folder's README gives these illustrative examples:

```
payment-acme-2026-04
ceasedesist-competitor-x-2026-04
breach-supplier-2026-04
separation-smith-2026-04
preservation-vendor-2026-04
```

The type prefixes in those examples are `payment`, `ceasedesist`, `breach`, `separation` and `preservation`.